**The stable parts of a request are the usual things to cache**

In many Claude applications the messages differ on every call while the system prompt and the tool definitions stay the same. Since cached work is reused only for identical content, these seldom-changing parts are where caching most commonly pays off. Claude's prompt caching supports this directly: a cache breakpoint, which is a `cache_control` field of type `ephemeral`, can go on a tool definition or on a system prompt, in addition to a text block inside a message.